**Q: Which host does the Desktop Steward plugin for Claude connect to?**

It connects to `relay.desktopsteward.com`. The plugin's Claude marketplace listing has a "What's included" list, and its first item is a connector named Desktop Steward that is shown connecting to that address. The connector is one of two included items. The other is a component named `desktop-steward`, which is for working with files and paperwork on the user's computer. The plugin as a whole lets Claude handle your files through the free Desktop Steward app installed on that computer.